**Round-0 diagnostic: two signals from transcripts, one from new runs**

In a Claude cost-reduction search, the round-0 diagnostic draws on two different data sources. Output-token share and turns per task come out of transcripts that already exist, namely the baseline repeats that were run to establish the eval's noise bar. Effort sensitivity cannot be read from those transcripts and has to be bought. The purchase is small: one or two cheap cells (eval runs of one model at one effort level), executed on the old model at an effort different from the baseline's.